"Did Tuesday's release cause the checkout bug that customers reported?" An engineering manager, Wen, asks Claude this in Slack and gets a partial answer. Claude can see the error rate, because the admin connected the monitoring tool, but it has no access to the ticket or the deploy.

The gap comes from how many systems are connected. In Claude Tag, a connector gives Claude its own credential for one tool, and read-only connectors are most useful in combination. An answer that joins the ticket, the deploy, and the error rate needs all three systems connected. Wen's fix is to ask someone with the Owner role or the Claude Tag Admin permission to add connectors for the system that holds the tickets and the one that records deploys, in **Organization settings > Claude Tag** under **Claude's access**.